A supervising attorney at a medical device maker has answered every setup question and faces a blank prompt, unsure what to try or what the tool does. The cold-start-interview skill in Anthropic's ip-legal plugin (claude-for-legal repository) plans for that moment. After writing the practice profile, Claude offers, "Want to see what I can help with?" If the answer is yes, it shows a tailored list of what the plugin does best.

Its suggested first step is `/portfolio`, described as "the fastest read on whether the plugin's portfolio register matches the real one." The user can instead describe what is on their plate and let Claude pick. The offer is meant to solve two problems together: not knowing what to do first, and not knowing what the plugin can do. It is skipped if the user already named a concrete first task during the interview.